Change can reach a privacy program from two directions: a new regulation arrives from outside, or the team's own practice drifts away from its policy. Anthropic's claude-for-legal repository gives each direction a separate tool in the Privacy Counsel Plugin (`privacy-legal`). Incoming regulations go to gap analysis, the `reg-gap-analysis` skill. Internal practice drift goes to the policy monitor, the `policy-monitor` skill.